**If I switch my Claude Code session to Opus, do my subagents stay on a cheaper model?**

*I assumed the model switch only touched the main conversation.*

Not necessarily. Subagents, which handle delegated work in their own context, can inherit the model of your session. When you switch to Opus, that switch also applies to every subagent that inherits the session's model, and a subagent's requests still draw on your usage.

For subagents that do simple tasks, set the model explicitly in the subagent configuration:

```text
model: haiku
```

With that line, the simple subagent runs on Haiku while your main Claude Code session uses Opus for the complex, multi-step work.